**Looking for a token that isn't shown**

Priyanka, a developer at a catering company, has misplaced the token for a supplier's ordering service. She knows that Claude Tag has it stored and hopes that a harmless edit will echo it back to her.

The token sits in a Bundle credential, a secret that a Claude Tag Bundle holds for an outside service. This one is of type `bearer`, which sends fixed headers. In the example response of the Claude API's beta Update Bundle Credential endpoint, such a credential's `auth` object looks like this:

```json
{"headers": [{"name": "Authorization"}], "type": "bearer"}
```

Each header appears by `name` only, and its secret value isn't shown. The response tells Priyanka that the credential sends an `Authorization` header, but not what it contains. She needs the token from elsewhere before changing a setting in `auth`, because that kind of update must include the secret.